After a long day of phone screens for restaurant managers, Lucía has a backlog of updates to record in Workable. Two people should advance, one is out, several need notes, and a promising walk-in has no record yet. She wants to know whether an AI assistant can make these changes or only look things up.

The Workable MCP server, which the Workable plugin on the Claude marketplace uses to connect an assistant to Workable, lists six tools for creating and acting on candidates. New records come under `create_candidate` and `create_talent_pool_candidate`. Progress through pipeline stages, the steps of a hiring process, falls to `move_candidate`, while `disqualify_candidate` covers the applicant she is ruling out. Her notes and assessments match `add_comment` and `add_review`. The listing presents these actions as available without leaving the AI interface.